`stop_reason: "compaction"` marks a successful response to an on-demand compaction request on the Claude API (beta `compact-2026-09-04`). The content of such a response is one signed `compaction` block, which holds the summary of the messages that were sent. Nothing else comes with it, so the response is not a regular conversational turn with reply text.